A cycling-gear retailer wants an agent that looks up what competitors announced and reads the relevant pages online. The developer also plans a second agent that only reworks internal product copy and has no reason to go online.

Both can be defined as Claude Managed Agents (beta) with Anthropic's `ant` CLI. Web access is set in the `configs` list of the `agent_toolset_20260401` tool, which has entries for `web_fetch` and `web_search`. The research agent enables both:

```sh
ant beta:agents create \
  --name "Research Agent" \
  --model '{id: claude-opus-5-6}' \
  --tool '{type: agent_toolset_20260401, default_config: {permission_policy: {type: auto}}, configs: [{name: web_fetch, enabled: true}, {name: web_search, enabled: true}]}'
```

The copy-editing agent uses the same `--tool` value with `enabled: false` on both `web_fetch` and `web_search`, the setting for any agent that doesn't need the web. The value is relaxed YAML with unquoted keys, which `ant` accepts for structured flags.